After years of PHP, a developer is moving a board game café's rules helper to Rust. The old script walked through each piece of Claude's reply and printed only the parts holding text, and he has started drafting the same loop again.

He can skip it. The response object in the Anthropic Rust SDK has a `text()` method, so Claude's answer prints in a single line:

```rust
let message = client.messages().create(params).await?;
println!("{}", message.text());
```

The Claude API quickstarts for Java, PHP and Ruby take the longer route: they iterate over the response's content blocks, the pieces a reply is made of, and print only the text blocks. His PHP version looked like this:

```php
foreach ($message->content as $block) {
    if ($block instanceof TextBlock) {
        echo $block->text . PHP_EOL;
    }
}
```

In the Rust quickstart, `message.text()` replaces that whole loop.